**Required customization in `/legal-response`**

The customization guidelines of the `/legal-response` skill, in Anthropic's Legal Productivity Plugin, state that every templated response "MUST be customized" with five things: correct names, dates and reference numbers; the specific facts of the situation; the applicable jurisdiction and regulation; correct response deadlines based on when the inquiry was received; and an appropriate signature block and contact information. The requirement sits within Step 5, where Claude fills in the template.